**`headers` in a Claude Code marketplace plugin entry**

`headers` is an object in a plugin entry of a Claude Code `marketplace.json`. It holds HTTP headers that Claude Code sends when it downloads that entry's archive. The marketplace source, the object that says where Claude Code fetches the marketplace file, can have `headers` too; a header set on the entry replaces one of the same name from there. The field requires Claude Code v2.1.238 or later.

```json
"name": "my-plugin",
"headers": { "X-Team": "platform" }
```